**What happens on the device during MCP sign-in**

Watching a colleague connect a managed MCP server, a remote server added by an administrator, a developer named Ravi notices the browser return to a `127.0.0.1` address. He is writing the authorization server for his own team's MCP server and wants to know what Claude Desktop will send and whether that local port stays open.

Claude Desktop's OAuth sign-in has three parts he needs to know about. It uses PKCE with the `S256` method. It sends a `state` value. And it opens a loopback listener on the device to receive the browser's return, by default at `http://127.0.0.1:53280/callback`.

The listener is temporary: Claude Desktop closes it when sign-in completes, and also when sign-in fails. Ravi plans for his authorization server to handle `S256` PKCE and the `state` value.